The public GitHub repository `https://github.com/anthropics/financial-services` holds the open-source financial services plugins, and it can be added as a marketplace in Cowork, a mode of the Claude Desktop app. Inside it are one core plugin, financial analysis, and several add-on plugins that build on the core: investment banking, equity research, and private equity. After the repository is added as a marketplace, the available plugins appear there.